**`user.interrupt` and open workflow runs**

`user.interrupt` stops a running agent in Claude Managed Agents (beta), but it ends none of the workflow runs that are open in the session. That affects what the event stream shows afterward. Ordinarily an interrupted turn finishes with a `session.status_idle` event. A workflow run that is running can keep the session in the `running` status, and so the idle event might not arrive.